# Telling `capp_` and `apr_` identifiers apart

An identifier with the prefix `capp_` belongs to a Claude Tag Bundle, while one with the prefix `apr_` belongs to a Bundle Domain, a network rule of that Bundle that allows or blocks requests. The difference matters when calling the beta Claude API endpoint Create Bundle Domain. The `capp_` value goes into the URL as the `bundle_id` path parameter, as in `/v1/organizations/claude_tag/bundles/capp_011CZkZjLP1cWxj5EtMmdgbq/domains`. The `apr_` value is assigned to the newly created rule and comes back as the response's `id`.